Three to six is the number of options that the shopping agent in Anthropic's commerce-agents repository is told to display in `present_products`, led by its recommendation. The `reason` attached to every option is limited to a single clause, and that clause points to a constraint the customer set which the option satisfies. Any meaningful difference among the options is called out as a trade-off in the accompanying text. These shortlist rules come from the `search-discovery` skill.